Mateo's study-planner prototype on the Claude API began with one function, so his Python code ran that function whenever Claude asked for anything. Now Claude can choose among three functions, and a reminder request comes back with the current time.

He needs a tool router, a function that matches each tool call from Claude to the right implementation. The Claude Academy course "Building with the Claude API" uses one `if` or `elif` case per tool:

```python
def run_tool(tool_name, tool_input):
    if tool_name == "get_current_datetime":
        return get_current_datetime(**tool_input)
    elif tool_name == "add_duration_to_datetime":
        return add_duration_to_datetime(**tool_input)
    elif tool_name == "set_reminder":
        return set_reminder(**tool_input)
```

The router checks the tool name, calls the corresponding function with the provided input, and returns the result. The `**` unpacks `tool_input` into keyword arguments. A fourth tool would get another `elif` case.